An employee whose employer holds rights to the intellectual property they create has three routes for contributing to Anthropic's k12-teacher-skills project. The employer can give permission to make Contributions on its behalf, waive its rights for those Contributions, or execute a separate Corporate CLA (Contributor License Agreement) with Anthropic. The Contributor represents that one of these holds, in addition to representing legal entitlement to grant the license. These representations form section 4 of the project's Individual Contributor License Agreement v2.2.